**I assumed the claude-for-legal study-plan skill gives every subject equal time. Is that right?**

It isn't. In normal mode, which applies when the exam is 4 or more weeks away, the study-plan skill in Anthropic's Law Student plugin weights subjects by weakness, and weak subjects get about twice (~2x) the hours of strong ones. Strong subjects are still reviewed, but they aren't drilled heavily. The skill then schedules day by day, stating which subject you study, which method you use and how long the session lasts. It is also told to leave slack in the schedule for your actual life.